Connectors in a Claude Cowork plugin are two-way integrations built on MCP, the Model Context Protocol, a universal standard for connecting AI applications to external data and tools. They let Claude read from and write to systems a team already uses, including Salesforce, Slack, BigQuery, Docusign, Jira and Google Workspace, with a growing directory of others. Connectors respect existing permissions, so Claude sees what the user sees.